Changing whether Claude asks before signing in to a site, replacing the stored copy of a password, and deleting a stored login all happen in one place. Pick the login, then toggle between "Ask every time" and "Always allow," choose "Update password," or choose "Remove." The path in Claude is Settings > Capabilities > Saved logins. Because the feature is a beta that is gradually reaching Pro, Max, and Ultra plans in the US, it may not have arrived on your account yet.